One customer, user or account may carry more than one ID: a primary key alongside a business key, a UUID alongside an integer, or an identifier from a legacy ID system. To capture this, Claude is instructed to ask an analyst which identifier is the main one and whether the same entity has several. That question, titled Primary Identifiers, is part of the data-context-extractor skill in the Data Analyst plugin of Anthropic's anthropics/knowledge-work-plugins repository.